After an admin removes a GitHub Enterprise (GHE) configuration, its last name can still be read from the Compliance API activity feed at `GET /v1/compliance/activities`. The removal record may include that name in `display_name`, together with `hostname` and `port`; all three fields are optional and nullable. Look for the activity whose type is `ghe_configuration_deleted`, which the API returns as a `GheConfigurationDeleted` object.